**Pairing session: should we pin a dated Claude model ID?**

*Two engineers are preparing a release that calls the Claude API.*

**Priya:** The release checklist says to pin exact versions. We call `claude-sonnet-5-6`, so I was going to look for its dated form.

**Tomás:** None is listed. Of the 18 current models, 17 have only an alias, which is the short undated identifier. That covers `claude-sonnet-5-6`, `claude-opus-5-6`, `claude-haiku-5-5` and the rest. The alias is what you send.

**Priya:** I have seen a dated one in the tagging service.

**Tomás:** That is `claude-haiku-4-5-20251001`, the full ID of Claude Haiku 4.5. No other current model has a full ID. Even for that model, the recommended identifier is the alias `claude-haiku-4-5`.

**Priya:** Could I borrow the pattern and add a date to the Sonnet alias?

**Tomás:** No. A constructed ID is a guess, and incorrect IDs cause API errors. Leave the alias as it is.

**Priya:** How do I tell that the string is complete? `claude-sonnet-5` looks cut short next to `claude-sonnet-5-6`.

**Tomás:** It is a whole alias for a different model, Claude Sonnet 5. Aliases are lowercase, in the form `claude-<family>-<version>`, and the dot in a version turns into a hyphen, so Claude Sonnet 5.5 is `claude-sonnet-5-5`. Fable 5, Mythos 5, Opus 5 and Sonnet 5 have no minor number and end at `-5`. The Models API shows which model a string names. With `client` as our Python SDK client:

```python
m = client.models.retrieve("claude-sonnet-5-6")
m.id
m.display_name
```

**Priya:** I'll add that lookup to the checklist and keep the alias.